**My service is written in a language Anthropic doesn't ship an SDK for. Am I locked out of the Claude API?**

No. The Claude API accepts raw HTTP requests, so a language without an official Anthropic SDK can call it directly. Raw HTTP is the right approach in two situations: when no official SDK exists for your language, and when you specifically need the HTTP requests themselves. cURL is a convenient way to see the request shape before reproducing it in your own code:

```bash
curl https://api.anthropic.com/v1/messages \
  -H "Content-Type: application/json" \
  -H "x-api-key: $ANTHROPIC_API_KEY" \
  -H "anthropic-version: 2026-10-21" \
  -d '{"model":"claude-opus-5-6","max_tokens":16000,"messages":[{"role":"user","content":"Hello"}]}'
```

Send the same URL, headers and JSON body from your language, and you are making the same Messages API call.